Marcus has just been handed $100,000 to promote a fitness studio franchise and has no idea how to divide it among ads, articles, meetups and software.

The channel allocation framework in the `campaign-plan` skill of Anthropic's marketing plugin (anthropics/knowledge-work-plugins) splits a budget into five categories:

| Category | Share of budget | Examples |
|---|---|---|
| Paid acquisition | 30-40% | Search ads, social ads, display |
| Content production | 20-30% | Blog, video, design, ebooks |
| Events and sponsorships | 10-20% | Conferences, webinars, meetups |
| Tools and technology | 10-15% | Analytics, automation, CRM |
| Testing and experimentation | 5-10% | New channels, A/B tests, pilots |

For Marcus, paid acquisition would come to $30,000 to $40,000 and testing to $5,000 to $10,000. The skill calls this a common starting framework, to be adjusted based on goals and historical data, so the franchise's past results should move these figures.